**How does each SDK language treat dictionary types in structured outputs?**

*Our services span Python, TypeScript, Java and Ruby. Before we share a data model containing a map of scores for `claude-opus-5-6`, what should we expect?*

Expect it to fail in all four, in two different ways. Claude structured outputs require every object key to be listed, and a map, dictionary or record type lists none.

* **Python and TypeScript SDKs:** a `dict` or `z.record()` field is sent as an object with empty `properties`. The API accepts it, but the model can return only `{}` there.
* **Java and Ruby SDKs:** the SDK raises an error.

When the score names are known, model them as a nested Pydantic model in Python or a `z.object()` in TypeScript. When they aren't, use an array of items with a `key` and a `value`. Some rules differ on Claude 5.5 and earlier models.